**Skills across surfaces**: a skill enabled in Claude settings doesn't produce identical output everywhere, because Claude adapts it to the surface, meaning the app it is running in. A research skill may yield a Word document in Cowork and detailed data breakdowns in Claude for Excel. Some skills may work better on one surface than on others. If you let Claude work across apps, it can orchestrate another app to apply the skill.